Data-driven attribution, according to the performance-report skill in Anthropic's marketing plugin, assigns credit for conversions algorithmically, based on conversion patterns. The skill lists it as best for the most accurate representation of which touchpoints deserve credit. Its limitation is that it requires significant data volume: conversion volume must be high for the results to be statistically meaningful.